**Looking up one RBAC Group when its ID is known**

A developer in a Claude Enterprise organization who already holds the ID of an RBAC (role-based access control) Group can fetch that group's record through the Claude API. The lookup is a GET request whose path ends with the ID:

```
GET /v1/organizations/rbac_groups/{rbac_group_id}
```

This operation is named Get RBAC Group. It returns the one group that matches the ID. Organizations that are not on Claude Enterprise cannot use it, because the whole RBAC Groups API is limited to Claude Enterprise.